To give people something to audit, Anthropic's single-agent-loop-kit repository includes a multi-agent support desk for the fictional company Tamberwick Home. Its starting state is one router and six subagents, kept in the `app/` directory with its gaps still present. For that reason the README warns against copying `app/` as a base for new work. One prompt in this "before" system opens with "You are the device diagnostics specialist at Tamberwick Home." and is stored at `examples/support-desk/app/prompts/diagnostics.md`.